`parse_evaluation_file` loads tasks from an XML evaluation file in the Claude Cookbook "Tool evaluation" notebook (September 10, 2025, Python). Using `xml.etree.ElementTree` on a trusted local file, it collects every `<task>` element and keeps those with both a `<prompt>` and a `<response>` (the expected answer), stripping whitespace:

```python
tasks = root.findall(".//task")
for task in tasks:
    prompt_elem = task.find("prompt")
    response_elem = task.find("response")
    if prompt_elem is not None and response_elem is not None:
        eval_dict = {
            "prompt": (prompt_elem.text or "").strip(),
            "response": (response_elem.text or "").strip(),
        }
        evaluations.append(eval_dict)
```

On a parse error it prints the error and returns an empty list.